A strategy manager at a regional bank keeps hearing that companies should rebuild their work around AI, but most of the examples she finds come from a single kind of business. She wants to see the idea discussed by people from several different sectors, one of them her own.

The Code with Claude session "Building AI-native across industries with NTT, Mizuho and Mercari" fits that need. It was a conversation on the event's Founder stage in which leaders from NTT, Mizuho and Mercari compared what building AI native looks like across three fields: telecommunications, banking and consumer commerce. Because the format was a comparison among three companies rather than one firm's account, banking was discussed alongside two quite different industries, and she can read her own sector against the other two.